**There must be a request parameter for the tone of what Claude says around a tool call, right? I looked at `tool_choice` and found nothing.**

`tool_choice` is the wrong place to look: in the Claude Messages API it governs whether Claude calls a tool and which one. The natural-language remarks that accompany a call are steered through prompting, and you have two means. Describe the style and content that you want in the system prompt, and supply `<examples>` in your prompts that show it:

```text
<examples>
Looking up the forecast for Tokyo now.
Fetching that order's details.
</examples>
```

Both approaches guide the comments, but Claude Sonnet 5.6, like other Claude models, might still phrase its explanations in various ways. Code that reads the response shouldn't depend on a specific format.